An insurance company runs a claims-triage agent on self-hosted Claude Managed Agents on GKE. While moving its sandboxes from the Agent Sandbox `v1alpha1` API to `v1beta1`, an engineer runs the loop that updates owner references, the links tying volumes, Secrets, pods and Services to their sandbox. A cluster admission policy rejects each Secret edit.

Remove `secrets,` from the loop and run it for each environment's namespace:

```bash
for object in $(kubectl -n cma get pvc,pods,services -o jsonpath='{range .items[?(@.metadata.ownerReferences[0].apiVersion=="agents.x-k8s.io/v1alpha1")]}{.kind}/{.metadata.name} {end}'); do
  kubectl -n cma patch "$object" --type=json -p '[{"op":"replace","path":"/metadata/ownerReferences/0/apiVersion","value":"agents.x-k8s.io/v1beta1"}]'
done
```

Skipping Secrets creates a recurring chore. Each time a sandbox that predates the move gets deleted, delete the Secrets with names beginning `<sandbox-name>-nonce`. If those Secrets stay, the session that used the sandbox can't get a new one.